**Timeline: the first install of a Zoom App**

A Zoom App is a web app that runs in the Zoom client's embedded browser. Its first installation uses Web OAuth, an authorization flow carried out through browser redirects. The Zoom plugin in Anthropic's knowledge-work-plugins repository gives this order of events.

1. The user clicks "Add" in the Marketplace.
2. The browser opens Zoom's OAuth page, `https://zoom.us/oauth/authorize?client_id=...&code_challenge=...`.
3. The user clicks "Allow".
4. Zoom redirects to the app's redirect URI with `?code=...` attached.
5. The backend exchanges that code and the `code_verifier` for an `access_token`.
6. Using the access token, the backend asks `/v2/zoomapp/deeplink` for a deeplink, a URL that opens the app in the Zoom client.
7. The backend redirects the user to the deeplink.
8. The Zoom client opens and loads the frontend URL in its embedded browser.
9. The frontend calls `zoomSdk.config({...})`, and the app is ready.

Steps 6 and 7 are required after web-based OAuth. The plugin's lifecycle outline labels the deeplink call as GET, while its code sample sends a POST:

```javascript
const response = await fetch('https://api.zoom.us/v2/zoomapp/deeplink', {
  method: 'POST',
  headers: {
    'Authorization': `Bearer ${accessToken}`,
    'Content-Type': 'application/json'
  },
  body: JSON.stringify({ action: '' })
});

const { deeplink } = await response.json();
res.redirect(deeplink);
```

The returned `deeplink` value is a URL like `zoommtg://zoom.us/...` or similar.